Pressing "Explain my schedule" in a youth soccer league's fixture planner produces nothing for a while, and then the whole explanation lands at once. The developer expected Claude's reasoning to trickle in line by line. The planner runs on Claude Sonnet 5.6 (`claude-sonnet-5-6`) through the Claude API, with `display` set to `"summarized"` inside the `thinking` parameter.

The delay comes from the model. On Claude Sonnet 5.6 and Claude Opus 5.6 (`claude-opus-5-6`), the thinking summary, a condensed account of Claude's reasoning, is delivered only once that reasoning has finished. Code that prints `thinking_delta` events therefore waits through a pause and prints afterward.

For coaches staring at an empty panel, the feature that fits is thinking titles, which show status during that pause. The summary still follows when the reasoning ends.